**When a user and an administrator add the same marketplace**

A user of Claude Desktop on 3P may add a plugin marketplace that the organization also configures. A match on any one of `repo`, `url`, or `name` is enough for the configured marketplace to take the place of the user-added one. Users can recognize the organization's version on the **Plugins** page, where it has a separate section carrying the label **Managed by your organization**.